Deleting a session and archiving a session are separate operations in Claude Managed Agents (beta), and the Python SDK gives each its own call. A cleanup helper can pick between them using only the session's ID. To delete, use `client.beta.sessions.delete`; to archive, use `client.beta.sessions.archive`. Pass the ID as `session_id` in either case.

```python
def clean_up(session_id, archive):
    if archive:
        client.beta.sessions.archive(session_id=session_id)
    else:
        client.beta.sessions.delete(session_id=session_id)
```